`POST /v1/user_profiles` is the Create User Profile endpoint of the Claude API. A platform calls it to register one of its end customers, and the response contains the ID that the platform then sends on the requests it makes for that customer. Two headers are accepted, and both are optional strings: `anthropic-version` and `anthropic-workspace-id`.

```http
POST /v1/user_profiles
```